An engineer at a freight insurance broker is handing organization chores to a colleague and expects no more admin sessions of his own. He already switched his `ant` CLI back to its everyday profile and assumes the elevated sign-in is gone.

It isn't yet. Switching back changes which profile is active, but the profile he used for the `org:admin` sign-in, the one that gave him organization-wide access to Claude Platform's Admin API, keeps its credential on disk. That suits someone who will need the credential for the next admin session. Since he won't, he logs out of that profile by name:

```bash
ant auth logout --profile admin
```

This revokes the profile's tokens on the server and deletes the credential. It is narrower than `ant auth logout --all`, which removes every profile and credential and is meant for someone with no other profile.